**I always thought a local `--plugin-dir` copy beats everything else. I launched Claude Code with my patched copy of a company plugin, and my changes aren't there. What happened?**

The flag can't override organization policy. When managed settings enable or disable a plugin by name, Claude Code ignores your `--plugin-dir` copy of that plugin. Open the **Errors** tab in the `/plugin` panel and you'll find this entry:

```text
--plugin-dir copy of "<name>" ignored: plugin is locked by managed settings
```

The lock works in both directions: it applies whether your administrator turned the plugin on or turned it off. This case differs from the `disableSideloadFlags` managed setting, which disables `--plugin-dir` altogether and makes `claude` exit at startup. Here the refusal concerns the named plugin's copy.